The `configs` object on a `computer_toolset_20260801` entry can switch off `zoom`, the member tool that lets Claude inspect a screen region at full resolution. Doing so removes about 410 input tokens from the roughly 4,500 that the computer use toolset's definitions add to a Claude API request. To confirm the effect, estimate the request beforehand with the token counting endpoint, then read the exact count from the response `usage`.

```json
{
  "type": "computer_toolset_20260801",
  "configs": {
    "zoom": { "enabled": false }
  }
}
```